**Does Claude Code say anything when an MCP server drops out halfway through a session? And what do I do then?**

Claude Code 2.1.273 (September 15, 2026) added a notification for that case. When a Model Context Protocol (MCP) server disconnected mid-session and automatic reconnection gave up, Claude Code showed a notice pointing at the `/mcp` command. Both conditions applied: the trigger was a disconnect followed by reconnection giving up.

A related failure got a clearer message in the same release. The error for an MCP server whose sign-in expired during a session was improved to explain how to re-authenticate, and it named `/mcp` as the way to do so. For either problem, a lost connection or an expired sign-in, the command to type in the session is:

```
/mcp
```